Years of maintenance logs for one wind turbine add up to roughly 700k tokens, and an energy company's developer wants Claude Opus 4.6 to read them all at once. He assumes that a request this large needs a special flag and a premium rate, so he has been splitting the logs by year.

Neither assumption held after March 13, 2026. On that date the 1M token context window came out of beta for Claude Opus 4.6 and Claude Sonnet 4.6, at standard pricing. Requests over 200k tokens worked automatically on those two models, with no beta header, so he could send the full log set in one request.

The change did not cover older models. As of March 13, 2026, the 1M window remained in beta for Claude Sonnet 4.5 and Claude Sonnet 4, and that beta was retired on April 30, 2026.